Six models is the smallest set that any platform lists for Messages API replies with Claude's thinking turned off. Half of them, Claude Sonnet 5.5, Haiku 5.5 and Opus 5, allow it only up to `high` effort, and the rest are Claude Haiku 4.5, Sonnet 5 and Opus 4.8. Absent are Claude Sonnet 4.6, Opus 4.5, Opus 4.6 and Opus 4.7, although Microsoft Foundry (hosted on Anthropic) lists all four. The platform with this short list is Microsoft Foundry (hosted on Azure).